# Troubleshooting: PR Steward can't run in its environment

**Applies to:** PR Steward in Claude Code, on GitHub pull requests. The environment is where PR Steward runs, and an Owner of the Claude organization selects it.

**Comment:** `PR Steward hasn't started: your Claude organization hasn't picked where it runs yet`
**Fix:** An Owner selects an environment for PR Steward. Then comment `@claude steward`.

**Comment:** `PR Steward hasn't started: it can't use the environment that your Claude organization picked for it`
**Fix:** An Owner selects a different environment. Then comment `@claude steward`.

**Comment:** `Claude PR Steward couldn't start on this pull request because the setup script`
**Fix:** Someone who can edit the environment repairs its setup script. Start PR Steward again after that.

**Comment:** `PR Steward hasn't started: the self-hosted runners it would run on need Claude Code 2.1.317 or newer`
**Fix:** Whoever runs the self-hosted environment updates its runners. Then comment `@claude steward`.

**Comment:** `Claude PR Steward: I've stopped watching this pull request because this repository has reached its monthly spend limit`
**Cause:** PR Steward runs in a self-hosted environment, and its spend reached the repository's monthly limit.
**Fix:** Ask an Owner to raise the limit, or wait until the first of the month (UTC). Then restart PR Steward in the way the comment describes.

**Comment:** `Claude PR Steward couldn't start, so it isn't watching this pull request`
**Fix:** Retry by adding the `claude-pr-steward-watching` label or commenting `@claude steward`.

A start request has to come from someone with write access. If PR Steward answers `PR Steward didn't start: only someone with write access`, have such a person add the label or post the comment.